**Hookify's `warn-sensitive-files` rule covers .env files, credentials and secrets, so it must use a separate condition for each, right?**

No, it has only one condition. The example rule in the hookify plugin, from Anthropic's anthropics/claude-plugins-official repository, puts a single item under `conditions`, and the alternatives all sit inside one regular expression:

```yaml
conditions:
  - field: file_path
    operator: regex_match
    pattern: \.env$|\.env\.|credentials|secrets
```

That item carries three keys. `field: file_path` names what gets checked, `operator: regex_match` says the check is a regex match, and `pattern` holds the expression `\.env$|\.env\.|credentials|secrets`, whose four alternatives are separated by `|`.